**Q: We're looking at Warp's Oz platform for cloud agent runs. I assume it only runs on Warp's servers, and that only the person who started a run can control it. Is that so?**

Neither assumption holds. Oz, Warp's cloud agent orchestration platform, offers three hosting arrangements: customers can self-host the platform, run it on Warp's infrastructure, or mix both. As for control, teammates can jump into an active session to see what an agent is doing and steer it, provided they have the right permissions. A colleague with those permissions could, for example, join a cloud run of Claude Code or the Warp Agent that you started, look at its actions and redirect it.